**`CLAUDE_CODE_PROXY_RESOLVES_HOSTS`: where it can be set**

`CLAUDE_CODE_PROXY_RESOLVES_HOSTS` is a Claude Code variable whose allowed location was narrowed in Claude Code 2.1.319 (November 6, 2026). Where the host manages the network, settings files lost the ability to set it. In that situation the variable has to be set in the process environment. The restriction was stated only for cases where the host manages the network.